**Ran the delete, yet one object from our old Claude Enterprise MCP tunnel is still sitting in the cluster. We use Argo CD. What now?**

Look at the object's finalizers. On an Argo CD install, the fix for a tunnel object that stays after deletion is to remove the `argocd.argoproj.io/hook-finalizer` finalizer from it. `kubectl edit` is one way to do that: open the object, take out that finalizer entry, and save.

This comes up in the last step of removing the tunnel, where you delete the stored credentials and clear any failed setup Job with its objects. Make sure you're in that install's own cluster context when you edit.